**Comparing the five variants that hold a string in `anthropic_beta_effective_spend_limits`**

In the Anthropic Terraform provider, the `anthropic_beta_effective_spend_limits` data source returns rows in a list named `items`. Each row has two nested blocks, `scope` and `source`, made up of named variants. Five variants contain exactly one read-only string, and the table below sets them side by side. Every line applies to `items.scope` and to `items.source` alike.

| Variant | Read-only string | Description in the schema |
|---|---|---|
| `user` | `user_id` | Tagged ID of the member the spend limit applies to |
| `workspace` | `workspace_id` | Tagged ID of the workspace the spend limit applies to |
| `organization_service` | `service` | None given |
| `rbac_group` | `rbac_group_id` | None given |
| `seat_tier` | `seat_tier` | None given |

Naming is where the variants differ most. Three of them add `_id` to the variant name: `user` gives `user_id`, `workspace` gives `workspace_id`, and `rbac_group` gives `rbac_group_id`. The `seat_tier` variant repeats its own name, so the full path reads `items.scope.seat_tier.seat_tier`. The `organization_service` variant uses a shorter word, and its attribute is just `service`.

Documentation is the second difference. Only `user_id` and `workspace_id` come with an explanation, and both are tagged IDs identifying what the spend limit applies to, a member in the first case and a workspace in the second. The attributes `service`, `rbac_group_id` and `seat_tier` are listed with their type, String, and nothing further.